A studio manager at an architecture firm brings in a freelance visualisation artist for a few weeks every quarter. Each time a project ends, she deletes him from the company's Claude organization, and each time a new one starts, she invites him again.

On a Claude Enterprise plan, the **No seat assigned** option handles this pattern. It takes away a member's access to Claude for the time being while leaving that person in the organization, which is why it suits contractors and colleagues who need Claude only now and then. The option sits in Organization settings > Members, in the dropdown under **Tier** next to the member's name. When the artist's next project begins, she picks "Enterprise seat" in the same dropdown and his access returns.